A profile in Claude's `ant` CLI is where a sign-in is stored. Each profile remembers its Claude Console organization and workspace and reuses them on later sign-ins. There are two ways to work in a different organization or workspace: sign in under a new profile, or change the existing profile's organization or workspace and then sign in again. Naming a profile that doesn't exist yet with `--profile` creates it during the sign-in.

```bash
ant auth login --profile work
```